An observability engineer collects Claude Code's OpenTelemetry data in her company's dashboards. After an update, a panel built on a safety event goes empty, and some MCP servers that used to be grouped under `custom` begin appearing under their own names.

Both shifts come from Claude Code 2.1.312. That release stopped sending the `claude_code.safety_event` OpenTelemetry event, so any panel relying on it has no new data. It also changed the `mcp_server.name` value: for fixed-URL remote MCP servers declared by plugins from the official Anthropic marketplace, it now reports the server's real name instead of `custom`. She retires the safety-event panel and updates her filters, since those marketplace servers no longer land in the `custom` group.